**I clicked "Add destination" on Claude's OpenTelemetry page and got a form. Is anything being exported yet, and must I name it?**

The first click starts the setup, and a second click saves it. As an admin, you open https://platform.claude.com/settings/opentelemetry, click **Add destination**, fill in the form, and click **Add destination** again. **Name** is optional; something like "Acme's observability platform" works.

A destination is your observability provider's OTLP/HTTP endpoint plus its authentication details. Once you add it, Anthropic sends traces of your organization's Claude Platform activity to that third-party endpoint, in accordance with your provider terms and access controls. After delivery, the provider holds the data outside Anthropic, under its own retention and access controls.